**Letting Claude on Amazon Bedrock decide about tools**

By default, Claude on Amazon Bedrock judges for itself whether a request calls for one of the tools it has been given. It is not required to use any of them. Of the three options that the `toolChoice` parameter offers, the other two both make tool use mandatory, and only this one leaves the decision to the model. The setting is called `auto` and is written out as follows:

```json
{"toolChoice": {"auto": {}}}
```